A coin total, the entries of a ratio table or the levels of an energy pyramid have to come out to the figures printed in the lesson, and the same holds for answer keys and worked examples. The way to confirm it is to work each computation through. Two neighboring rules cover what the teacher reads: notes are written as finished sentences, and each predicted error is one specific wrong answer of the kind a real student gives. All three are instructions to Claude in the output contract of the `k12-lesson-plan-creation` skill for Claude for Teachers.